**An app for landscape gardeners that answers everything**

"It's only for gardeners, so surely it counts as restricted." That was a founder's reasoning about her mobile app, which landscape professionals use to ask Claude about soil and planting plans. In practice they also ask about client emails, van repairs and anything else, and the app displays each reply untouched.

Claude Platform sorts offerings into promptable and non-promptable by what end customers can do. A general-purpose assistant, where end customers can ask anything and receive Claude's answers as written, is a promptable offering. That holds even when the assistant is built for one profession, so aiming the app at gardeners does not change the result. The founder checks two things: whether her users can ask anything, and whether Claude's answers reach them as written. Both are true of her app, which makes it promptable.